**`sessions.resources` methods**

`client.beta.sessions.resources` manages the resources attached to a session in Claude Managed Agents (beta). Its first method is `add`, where most other resources have `create`. The rest, in Python and TypeScript, are `retrieve`, `update`, `list` and `delete`, and no archive method exists. The Go SDK follows the same pattern, starting with `Add`.

```
Python / TypeScript
client.beta.sessions.resources.add / retrieve / update / list / delete

Go
client.Beta.Sessions.Resources.Add / Get / Update / List / Delete
```